**Q: Our registry connector can't filter on everything. My understanding is that Clinical Trial Forecast still uses it and records the limitation. Have I got that right?**

Yes. When a run of the Clinical Trial Forecast skill (in Anthropic's anthropics/life-sciences repository) searches the registry through an allowed connector, the sub-agent is told to call the connector's search tool with the query's own filters from `registry/queries.json`. Those are the condition or intervention, the statuses, the phases, and the date range from `advanced_query`. It asks for as many results as the group keeps, a number called the group's cap. If the connector cannot apply one of the filters, the sub-agent says so in the query's note.